To learn who is working on something, Anthropic's enterprise-search plugin checks who is assigned the tasks, who wrote the messages and who collaborates on the documents. To learn when something happened, it uses a wide date range and looks for timestamps. An open-ended request for everything known about a topic leads it to search broadly through all connected sources and synthesize what it finds. In the plugin's search-strategy skill, these three approaches belong to the Person, Temporal and Exploratory query types, in that order.